One session per launch, and only sessions that you started: this is how a Claude Code self-hosted runner behaves when it is started with the command below. It stays up between turns and exits after the session has been served, so each additional session needs a restart.

```bash
claude self-hosted-runner --environment-secret-file '/etc/claude/environment-secret' --base-dir '<writable-dir>' --lock-to-account '<your-email>'
```

Put a dedicated absolute path in place of `<writable-dir>` and your claude.ai email address in place of `<your-email>`. The restriction to your sessions comes from `--lock-to-account`. Self-hosted environments, which these runners serve, are in public beta on Team and Enterprise plans.